Marcus maintains an internal billing API. So that Claude Code sessions on the team's self-hosted runners could call it, he has been pasting the API token into each session by hand, and he would like to stop.

The self-hosted Agent Proxy (public beta, requires Claude Tag) removes that step. This proxy runs in his network and checks a session's requests with Anthropic before forwarding them. When Anthropic allows a request, the proxy adds the credential that the organization saved for the request's host, so the session uses the billing API without being given the token.

Two risks remain. Sessions can use whatever the saved credential can reach, and if the billing API repeats the credential in a response, the session can read it. Marcus should therefore save a narrowly scoped, short-lived token.